# Support reply: "My agent update returns 409, but I'm sending the values it already has"

**The report.** A developer using Claude Managed Agents (beta) with the Python SDK wrote that this call failed with a 409 error, even though the agent's stored system prompt already matched the text exactly:

```python
updated_agent = client.beta.agents.update(
    agent.id,
    version=agent.version,
    system="You are a helpful coding agent. Always write tests.",
)
```

**The reply.**

The 409 comes from `version`, not from `system`. Sending `version` tells the API which version of the agent you last read, and the update applies only while the agent is still at that version. Your `agent` object was read earlier, and the agent has moved on since. The request is refused on that mismatch even if every field in it equals what is stored.

To recover, read the agent again and retry with the fresh version. After a successful call, `updated_agent.version` reports the version that resulted. If you ever fill in the number yourself, it must be 1 or higher. The same field is spelled `Version` in C# and Go.

You asked whether you could avoid the error. You can, because `version` is optional:

```python
unconditional_agent = client.beta.agents.update(
    agent.id,
    description="Writes and reviews code.",
)
```

This form applies no matter which version is current. The cost is that two concurrent updates to the same field or `metadata` key resolve to the later value, and neither caller gets an error. A request can also fail with a 429 error when too many writes hit the agent at once.

Since you edit this agent by hand from an internal tool, keep `version`: it is the recommended default for interactive callers. Leaving it out suits a declarative apply loop that owns the agent, for instance a CI job that syncs agent definitions checked into a repository.